A story about the formatted report a colleague got back from a delegated task is the kind an organization should circulate after introducing Claude Cowork; simply noting that someone tried it is not the point. Such stories can be drawn from pilot users and from champions, who are the adopters helping their peers. Alongside them go early tips, quick wins, and a nudge toward the training resources and support channel. This mix makes up the post-launch communications for week 1.